# Decision guide: 5-minute cache, 1-hour cache, or keep-alive requests

Prompt caching on the Claude API stores a repeated prompt prefix for either 5 minutes or 1 hour. A third option is a keep-alive request, an extra call whose only purpose is to refresh the 5-minute cache during a pause. The figures below come from Anthropic's 20-issue triage job on the Messages API, with pauses inserted before a share of turns.

**How often does a pause outlast 5 minutes?** The two durations break even near 3% of turns: about 3.3% on Claude Sonnet 5, 3.1% to 3.2% on Claude Opus 5.5, and about 3.1% on Claude Sonnet 5.5. Below that share, the 5-minute cache is the cheaper duration. Above it, the model decides the next step.

**Claude Sonnet 5 or Claude Opus 5: choose the 1-hour duration.** Keep-alives sent with `max_tokens: 1` beat it by 7.7% on Claude Sonnet 5 with 5% of turns paused and roughly tied at 10%. Claude Opus 5 showed no measurable difference at either share. With 6 minutes or more before every turn, keep-alives cost more on both.

**Claude Opus 5.5: it depends on the pattern.** With 5% and 10% of turns paused, `max_tokens: 1` keep-alives came in 8% to 18% under the 1-hour setting. With a pause ahead of every turn, the 1-hour setting won:

| Pause before every turn | Extra cost of keep-alives |
| --- | --- |
| 6 minutes | 4% to 6% |
| 20 minutes | 9% to 10% |
| 45 minutes | 56% to 58% |

**Can a refresh skip output?** Yes. On Claude Fable 5.1, Claude Opus 5.5, Claude Sonnet 5.5, and Claude Haiku 5.5, a `max_tokens: 0` request 4 minutes after the write produced no output and left the entry readable at 8 minutes.